Lena, a finance analyst, is building a report that groups projects by their labels. She needs every label category the organization has defined, and one old record refers to a category that may since have been archived.

In the Claude beta API these categories are project tag keys. One call lists the organization's tag keys, newest first:

```
GET /v1/organizations/apps/project_tag_keys
```

A second call fetches a single key by its ID:

```
GET /v1/organizations/apps/project_tag_keys/{project_tag_key_id}
```

The single lookup works whether or not the tag key is archived, which answers her second need: she can pass the ID from the old record and still retrieve the key. Because the list is ordered newest first, recently added keys appear at its top.